**`"resources": "dynamic"` (MCP Skills extension)**

In a skill entry of the MCP Skills extension (`io.modelcontextprotocol/skills`), this field value marks generated content that has no stable digests:

```json
"resources": "dynamic"
```

Hosts MAY decline skills marked this way. A host that accepts one MUST still verify the frontmatter of `SKILL.md`. It also MUST NOT treat persisted approval, meaning a user's stored approval of the skill, as covering arbitrary future content.